An internal archive tool at a publishing house on Claude Enterprise reads activity events without trouble, yet listing chats fails with a 403:

```json
{
  "error": {
    "type": "permission_error",
    "message": "Missing required scopes. Got: ['api:admin', 'read:compliance_activities'] Needed one of: ['read:compliance_user_data', 'read:org_audit']"
  }
}
```

The tool is calling the Compliance API with a Console Admin API key. Content and directory endpoints, such as chats or files, require a scope that only a Compliance Access Key created in claude.ai can carry. An Admin API key therefore gets a `permission_error` that names the scope the endpoint family requires. The message lists the scopes the key holds after "Got" and the acceptable ones after "Needed one of".

To list chats, the developer needs the primary owner or an organization owner to create a Compliance Access Key in claude.ai with `read:compliance_user_data`.